**Which label to show for an MCP prompt**

A client that lists Model Context Protocol (MCP) prompts in its interface has a readable label such as "Request Code Review" and an identifier such as `code_review` to choose from. In specification 2026-07-28, the human-readable label for end users is the optional `title` field of `Prompt`, and the identifier for programmatic or logical use is `name`. The prompt below has no `title`, so the client should fall back to displaying its `name`.

```json
{ "name": "code_review" }
```